The Models API lets a program discover at runtime what a Claude model supports. Every available model comes back with `max_input_tokens`, `max_tokens` and a `capabilities` object. The first two fields carry the model's token limits, and the object describes the capabilities that the model supports. An application on Claude Platform can read these values from the response instead of keeping its own table of them.